**Code review: listing an agent's calls to Claude's memory tool in Python**

The change adds a loop that prints how an agent used the Claude API memory tool, `memory_20250818`, which keeps notes in a persistent `/memories` directory. It follows the Claude Cookbook context engineering tutorial (March 20, 2026), where `memory_s2.messages` holds a session's messages as dictionaries.

```python
for msg in memory_s2.messages[:8]:
    if msg["role"] == "assistant" and isinstance(msg["content"], list):
        for block in msg["content"]:
            if block.get("type") == "tool_use" and block.get("name") == "memory":
                inp = block.get("input", {})
                print(f"\n[memory {inp.get('command', '?')}] {inp.get('path', '')}")
```

**The filter is right.** A memory call is a `tool_use` block named `"memory"` in an assistant message, and its `input` has the `command` (`view`, `create` and `str_replace` are examples) and the `path`.

**The expected output is known.** For the tutorial's follow-up session, which had an earlier session's notes, the loop yields three lines:

```
[memory view] /memories
[memory view] /memories/aging_model_organisms_comparison.md
[memory str_replace] /memories/aging_model_organisms_comparison.md
```

The second call loaded about 2,700 tokens of notes. Between the second and third calls the agent read just the four documents those notes lacked, then edited the same file instead of creating another.

**The first line comes from the tool's own prompt.** `memory_20250818` auto-injects a system prompt that covers the basic mechanics: check memory first and assume interruption ("ALWAYS VIEW YOUR MEMORY DIRECTORY BEFORE DOING ANYTHING ELSE... Your context window might be reset at any moment").

**Each printed line is also a cost.** Every memory read and write adds tool-call overhead. In exchange, saved notes persist across sessions losslessly, although memory does nothing about context growth inside the running session.